**`client.messages.create` with a manually cached, one-hour system block**

`client.messages.create` in the Claude API Python SDK performs manual prompt caching with a 1-hour lifetime when the system prompt is a text block whose `cache_control` includes `"ttl": "1h"`. TTL stands for time-to-live. The full call names the model `claude-opus-5-6`, sets `max_tokens` to 16000, passes `system` as a one-item list, and sends a single user message.

```python
response = client.messages.create(
    model="claude-opus-5-6",
    max_tokens=16000,
    system=[{
        "type": "text",
        "text": "You are an expert on this large document...",
        "cache_control": {"type": "ephemeral", "ttl": "1h"}
    }],
    messages=[{"role": "user", "content": "Summarize the key points"}]
)
```